An open-source maintainer receives a large contribution from someone new. Reading the diff tells him what changed, but he also wants to know whether it adds security problems, repeats existing code, or affects how much of the project is tested.

The `codacy-code-review` skill in the Codacy plugin for Claude Code addresses those questions. It enriches pull request code reviews with Codacy data in four areas: quality issues, security findings, coverage, and duplication. His three worries correspond to security findings, duplication, and coverage, and quality issues come along as the fourth. The skill is meant for requests to review a PR (pull request) or to check what a pull request introduced. After adding the Codacy plugin from the Claude marketplace, he can ask Claude Code to review the contributor's pull request, or ask what it introduced, and both wordings match the skill's stated purpose.